`sessionRef.start({ sdkToken: token })` is the call that begins a customer's co-browsing session in the Zoom plugin's customer support guide (anthropics/knowledge-work-plugins). `sessionRef` holds the Zoom Cobrowse SDK session saved at initialization. The call runs when the customer clicks the support button, after the click handler has POSTed to the developer's `/cobrowse-token` endpoint with `role: 1` (customer) and the case ID and read the token from the response.

```javascript
const response = await fetch("/cobrowse-token", {
  method: "POST",
  headers: { "Content-Type": "application/json" },
  body: JSON.stringify({
    role: 1,
    userId: "customer_" + Date.now(),
    userName: "Customer",
    caseId: caseId
  })
});

const { token } = await response.json();
sessionRef.start({ sdkToken: token });
```